A multiplayer game studio generates character dialogue with the Claude API from three clusters: one on AWS EKS, one running SPIRE, and one on a smaller hosting provider. The developer planned to copy a single token-signer address into all three setups.

Workload Identity Federation (WIF) on Claude Platform needs a federation issuer, the registered signer of the pods' tokens, and the right one depends on the Kubernetes setup:

- On the managed services AWS EKS, Google Cloud GKE and Azure AKS, the issuer URL is provider-managed.
- On a cluster running SPIRE, the issuer is the SPIRE OIDC Discovery Provider rather than the cluster API server.
- On any other distribution or managed provider, the issuer URL is the one that the cluster reports.

For the studio's third cluster, this command prints the value:

```bash
kubectl get --raw /.well-known/openid-configuration | jq -r .issuer
```